**Q: I've edited a lot of configs and ended up with settings that contradict each other. I gather `/corporate-legal:customize` is supposed to watch for that. True?**

True. The customize skill in the corporate-legal plugin, from Anthropic's anthropics/claude-for-legal repository, tells Claude to flag the tension whenever a change would make the practice profile internally inconsistent. It gives two examples. In the first, the Public Company module is off while "SEC counsel" appears in the escalation chain. In the second, an aggressive risk posture is paired with a $25K materiality threshold. The instruction in these cases is to flag the inconsistency to the user.